**A contractor told me "we'll just use Claude on Google Cloud" as though that were one product. Is it?**

It's two products, and the sentence doesn't say which one the contractor means. Claude Models on Google Cloud (Anthropic managed) is the Claude API operated by Anthropic and reached through a Google Cloud project. Claude Models on Google Cloud (Google managed) is Claude on Vertex AI, which Google operates as part of Google Cloud's Agent Platform.

Even the longer name, "Claude Models on Google Cloud", covers both when the parenthetical is missing. Ask the contractor directly whether the plan is Anthropic managed or Google managed. If code already exists, the SDK client name can settle it: `GoogleCloud` in the name means Anthropic managed, and `Vertex` means Google managed.